Provider URL `https://token.actions.githubusercontent.com` and audience `sts.amazonaws.com` are the two values to enter when an AWS account is set up to accept sign-ins from GitHub Actions jobs. They define the IAM OIDC identity provider for GitHub, which is created only when the account lacks one. The Claude Security GitHub Action, which scans repositories for vulnerabilities, depends on this provider when it uses Amazon Bedrock.